**Why signatures don't stop unwanted traffic**

Noor's MCP server signs every webhook, so she assumed that nobody could abuse it. A colleague then subscribes an unrelated site's URL with a secret he made up, and that site receives every POST.

The client-supplied HMAC secret stops a third party from being deceived, because forged deliveries fail verification. It does not stop flooding. The MCP Events extension (SEP-3415, 2026-10-05) therefore says a server MUST NOT begin delivering to a callback URL until the endpoint's intent is confirmed by one of four means:

1. A verification handshake, in which the endpoint echoes a challenge nonce.
2. A match against a server-configured allowlist.
3. Prior out-of-band verification, such as registration and confirmation in the server's dashboard.
4. A receiver-published document at `/.well-known/mcp-webhook-receiver.json` that covers the URL.

Noor must hold deliveries until one of these succeeds.